**`EventDeltas` takes a slice**

`EventDeltas`, an option for opening a Claude Managed Agents event stream in the Go SDK's beta API, has the type `[]anthropic.BetaManagedAgentsDeltaType`. A single value is therefore still wrapped in a slice literal. Listing `"agent.message"` requests the deltas, meaning incremental pieces of text, that live previews of agent messages are built from. They arrive as `event_delta` events, which an `anthropic.BetaManagedAgentsEventAccumulator` assembles into the text so far.

```go
EventDeltas: []anthropic.BetaManagedAgentsDeltaType{"agent.message"}
```